**Q: I'm new to Managed Agents. My UI shows every `agent.message` event, but it stays blank while the agent launches scripts. How do I get it to tell me what's happening?**

Ask it. In a Claude Managed Agents session with async tools (beta, header `managed-agents-2026-04-01`), text that the agent writes in the same response in which it starts a script or a wait might have no `agent.message` event. A UI built on those events can miss that text entirely.

While scripts are open, send a `user.message` that requests a report, such as "How far has the deploy got?" Doing so makes a report more likely, though not certain. If the agent starts another script or wait in the response that holds its reply, that reply might also never reach you as an `agent.message`.